**Q: Can I use `/model` in a Claude Code `-p` run, and will it overwrite my saved default the way it does interactively?**

You can use it, provided you're on Claude Code v2.1.205 or later, which `/model` requires in non-interactive mode (the `-p` flag). It won't change your default there: a model set with `/model` under `-p` applies to the current session only.

That differs from an interactive session, where typing `/model <name>` writes the `model` field in your user settings and becomes the default for new sessions. A script that sets the model with `/model` in a `-p` run therefore leaves your everyday choice alone.